**New to this, so bear with me. If a note mentions a relative's illness and I export from clinical-note-extract to FHIR, does it show up as the patient's Condition?**

It does not. The clinical-note-extract skill in Anthropic's anthropics/healthcare repository tags each finding with an `experiencer`, which says whom the finding is about: `patient`, `family_member` or `other`. In the optional FHIR export, any finding where `experiencer != patient` maps to `FamilyMemberHistory.condition` and not to a `Condition` resource. The test is written as "not the patient", so a relative's illness tagged `family_member` lands in `FamilyMemberHistory.condition`.